**Q: All I have is a log of outgoing HTTP requests to Claude. What would a request to the Google managed service look like?**

Two things in the URL identify Claude Models on Google Cloud (Google managed), the service where Google operates Claude. The host is an Agent Platform host (Agent Platform is the Google Cloud product formerly named Vertex AI), and the path includes this segment:

```
.../publishers/anthropic/models/{model}
```

Here `{model}` stands for the model being called. Log lines that match both signs come from the Google managed service and not from Google Cloud's other Claude service, Anthropic managed.